**Making threads follow pull requests only on request**

Some users want a Cowork project thread to react to reviewer comments or failed checks only when they ask for it. The way to get this is to open **Settings** in Claude Desktop, choose **Claude Code**, and turn off **Auto-fix pull requests**. An off position can't always be trusted, because a never-used switch may display as off even though following is active; switching it on and off once fixes that. Threads follow pull requests in organizations with their own model provider for Claude Desktop, the project coordinator turned on, and the GitHub connector set up.